Commas separate the entries when an environment variable carries several values for a self-hosted Claude Managed Agents server. A setting of the list type accepts that comma-separated string only in its variable form. The same setting written in the settings file, which is `compose.config.yaml` on Docker Compose or the chart's `server.config` value on Kubernetes, uses a YAML list for its entries.